The dcf-model skill in Anthropic's financial-services repository marks one rule for its Discounted Cash Flow models as non-negotiable: formulas over hardcodes. Every projection, margin, discount factor, present value and sensitivity cell must be a live Excel formula, never a number computed in Python and written in. With the openpyxl library, the skill contrasts the two approaches:

```python
ws["D20"] = "=D19*(1+$B$8)"     # correct
ws["D20"] = calculated_revenue  # wrong
```

The stated reason is that the model must flex when the user changes an assumption.